**I only want what the agent says printed to the console. Where is the text in a Managed Agents stream event (Java)?**

It lives in the content blocks of agent message events. In the Anthropic Java SDK, test the Claude Managed Agents event with `isAgentMessage()`, convert it with `asAgentMessage()`, and walk its `content()`. Each block's `text()` is optional, so use `ifPresent` and print the inner `text()` string:

```java
for (var event : stream) {
    if (event.isAgentMessage()) {
        event.asAgentMessage().content().forEach(block ->
            block.text().ifPresent(textBlock -> System.out.print(textBlock.text())));
    }
}
```

The `stream` variable comes from `client.beta().sessions().events().streamStreaming(session.id())`, and iterating it this way takes Java SDK 3.3.0 or newer. A complete loop also needs exit conditions for idle and terminated events, plus answers for any tool calls that pause.